**The `--protocol-era modern` flag of the MCP Inspector**

The flag `--protocol-era modern` makes the MCP Inspector, a testing tool for MCP servers, use the 2026-07-28 version of MCP in place of its default, 2025-11-25. "Modern" is the Inspector's name for 2026-07-28, the version that recent releases of Claude Code ask each server for and use if the server supports it. For a Python server:

```bash
npx @modelcontextprotocol/inspector --protocol-era modern python path/to/server.py
```

The flag also works on the command line, placed after `--cli`.